One call in your code, up to three uploads on the wire: that can happen with the Claude Plugins API, and the code is shown just the final response. If attempt one stored the version and the last attempt came back as a `409` lacking an `error_code` or as a `429`, resending right away risks a duplicate. Check what was stored first in those two cases. The extra requests come from the automatic retries that the Claude SDK and the `ant` CLI perform by default.